**Q: Stable or beta? I want to know how much churn to expect from the Swift package that brings Claude into Apple's Foundation Models framework.**

Beta. Claude for Foundation Models carries beta status on the Claude API, and its APIs might change while the beta lasts, so code you write today could need adjusting later. The package is built against the server-side language model API of Apple's Foundation Models framework, and that API arrived in the OS 27 betas. Its requirements are beta software as well: iOS 27, macOS 27, visionOS 27, or watchOS 27, along with Xcode 27.